**The Claude Agent SDK can't find my project's skills even though the files exist. Does the working directory matter?**

Yes. The SDK loads skills from `.claude/skills/` in the directory given by the `cwd` option, and from `.claude/skills/` in every parent directory up to the repository root. Make `cwd` point at the directory that contains `.claude/skills/`, or somewhere below it, within the same repository.

```typescript
const options = {
  cwd: "/path/to/project", // .claude/skills/ here or in a parent directory
  settingSources: ["user", "project"],
  skills: "all"
};
```

Python uses the same `cwd` name: `ClaudeAgentOptions(cwd="/path/to/project", setting_sources=["user", "project"], skills="all")`. If you set the setting sources explicitly as shown, keep `project` in the list so that project skills load.